**I'm new to running these. A runner says it couldn't use its CA or client certificate files when connecting to the self-hosted Agent Proxy. Should I reissue the proxy's certificate?**

That reason points at the runner's own files, so look there. CA stands for certificate authority, and the message is about the CA and client certificate files that this runner uses when it connects to the self-hosted Agent Proxy. There are two checks. First, confirm that each file is valid PEM. Second, confirm that the client key matches the client certificate. The proxy's listener certificate, `tls.crt`, is what you inspect for a different reason, a certificate or TLS handshake failure.